**Receiving events on a machine with no public address**

A consultant runs her agent on a desktop behind an office network. The remote MCP server she uses wants to send incident notifications to a web address, but nothing on the internet can reach her machine.

Under the MCP Events extension (SEP-3415, created 2026-10-05, status Final), the webhook callback URL does not need to be the client itself. A common deployment is a forward proxy: the MCP server POSTs events to the proxy, and the proxy serves them to clients by poll or push. Her client names the proxy's address in `events/subscribe`:

```json
"delivery": {
  "mode": "webhook",
  "url": "https://proxy.example.com/hooks/client123",
  "secret": "whsec_<base64-of-24-to-64-random-bytes>"
}
```

The proxy answers the server's POSTs with 200 OK, and her desktop fetches events from the proxy. How an event travels from the webhook endpoint to the client SDK is implementation-defined.